The commit choice at the end of `/claude-api hillclimb` arises if the eval and its flow directory (the run's working files) are not already committed. It has three options: commit the eval, commit the eval plus transcripts, or don't commit. The offer includes fresh file and size counts, since multiple rounds now exist. Committing the eval is the recommended option, because it lets the Claude-powered app be re-baselined on the next model without rebuilding the eval.